Before tidying her game studio's Slack setup, Hana wants a list of rooms that choose their own model or reply behaviour. In the Terraform output she sees an identifier that looks nothing like the ones Slack shows, and she wonders what it is.

She is reading the `anthropic_beta_claude_tag_slack_channels` data source of the Anthropic Terraform provider (public beta), where `sources` gives the settings level behind each Claude Tag setting. Under both `items.sources.model` and `items.sources.reply_mode`, the `slack_channel` level has one read-only string, `slack_channel_id`. It is the channel's identifier and starts with `slch_`:

```
items.sources.model.slack_channel.slack_channel_id
items.sources.reply_mode.slack_channel.slack_channel_id
```

An item's own `id` also starts with `slch_`. The data source's optional `slack_channel_id` argument shares the name but takes something else: Slack's identifier for the channel, not the channel object's `id`. Hana therefore doesn't pass the `slch_` value into that filter.